Requests that start failing immediately on an install of a Claude Enterprise MCP tunnel are what happens when the certificate authority (CA) it still relies on gets revoked. There are two ways to end the failures. One is replacing the CA, and the other is having an Owner add the same CA again. The second is ruled out whenever the CA's key might have been exposed.